# OIDC trust for Claude Security scans: Amazon Bedrock and Microsoft Foundry compared

On both Amazon Bedrock and Microsoft Foundry, the Claude Security plugin's GitHub Action signs in with a GitHub OIDC token, and the cloud matches the token's full subject. A full subject is either `<subject>:pull_request` or `<subject>:ref:refs/heads/<branch>`, the latter once for each branch of a scheduled or manual scan. Here `<subject>` is the repository's OIDC subject prefix.

| | Amazon Bedrock | Microsoft Foundry |
| --- | --- | --- |
| Identity | An IAM role for this job alone | A Microsoft Entra application for this job alone |
| Issuer | `https://token.actions.githubusercontent.com`, as the provider URL of an IAM OIDC identity provider | `https://token.actions.githubusercontent.com` |
| Audience | `sts.amazonaws.com` | `api://AzureADTokenExchange` |
| Subject matching | The `sub` condition lists each full subject | One federated credential per full subject |
| Variables | `AWS_ROLE_TO_ASSUME` holds the role's ARN | `AZURE_CLIENT_ID` and `AZURE_TENANT_ID` hold the application's IDs |

On AWS, the identity provider is created only when the account lacks one for GitHub. The role's trust policy then demands three `StringEquals` conditions, `aud`, `repository_id` and `sub`, each key carrying the prefix `token.actions.githubusercontent.com:`. The `repository_id` value is the repository's numeric ID. On Azure, anyone who builds the application with the CLI also creates its service principal with `az ad sp create`.

The two sample workflows share one guard on the cloud sign-in step:

```yaml
        if: github.event.pull_request.head.repo.full_name == github.repository || !github.event.pull_request
```

Because of it, sign-in happens only when a pull request comes from the same repository or when the triggering event is not a pull request at all.